**What got cheaper after Claude Fable 5?**

The base price did not move: it stayed at $10 / $50 USD per million tokens. Cache writes were also left unchanged. The reduction was in prompt cache reads, set at 0.025x the base input price, or $0.25 USD per million tokens. Because cache read prices vary from model to model, that number describes only the two models launched on September 1, 2026: Claude Fable 5.1 and Claude Mythos 5.1.